**Once I install a Claude artifact as an app, is it a frozen standalone copy I can use on a plane?**

No. With the Install as app beta, the app is still the same artifact, displayed in a window of its own. When you or another editor changes the artifact, the app changes too. Opening it requires being online and signed in to Claude Desktop, so you can't open it without a connection.

The installed app can use Claude and your connectors the same way the artifact does. Building the app counts toward your plan's usage limits, and so do any requests the app makes to Claude.